**Adding details while a Claude Tag session is queued in Slack**

Suppose you asked `@Claude` for something in Slack, it hasn't started, and you remember a detail you left out. Put the detail in the existing thread with a mention of Claude. Restating the request in a fresh thread would just place another session in the queue behind the one you already have. This advice applies to Claude Tag sessions showing the "Still waiting for available capacity" message. Give the session a few minutes, and if several more go by with no start, contact whoever manages your organization's Claude account at claude.ai, who is often not your Slack administrator.